A platform engineer named Tomasz maintains his team's Claude Code plugins in one folder on disk. Every time he fixes a typo in a script, he raises the plugin's version number, believing that nothing else will make the change appear.

He can drop that habit. A marketplace is a catalog of plugins, and Tomasz added his from a local path, with each plugin listed by a relative path such as `./plugins/formatter`. Claude Code loads such a plugin in place from its path inside the marketplace folder. Edits to the source directory take effect at the next session start, or immediately when he runs this in the session:

```text
/reload-plugins
```

No version bump is needed. The plugin's hook processes, MCP servers and LSP servers receive a `CLAUDE_PLUGIN_ROOT` value that points at the source directory, so they work against the files he is editing.